**Replacing, keeping or clearing a service account's description in the Claude API**

An update to a service account, which is a named non-human identity in an organization, can treat its descriptive text in three ways. A new string with a length of up to 2000 overwrites the old text. Leaving the field out keeps what is there. Passing `null` wipes it, after which an empty string is what gets stored:

```json
{ "description": null }
```

All three outcomes are controlled by the optional `description` body parameter of the Claude API's beta Update Service Account endpoint.